**I have our Entra ID tenant ID and client ID for Foundry. Where do they go in Claude Desktop's managed settings?**

Two string keys hold them, both added in Claude Desktop v1.9255.0 (2026-05-26). The Entra ID tenant ID goes in `inferenceFoundryTenantId`, and the Entra ID client ID goes in `inferenceFoundryClientId`. These are the MDM names, used for plist or registry deployment.

If you configure through a local JSON file or bootstrap remote configuration instead, set `tenantId` and `clientId` directly under `inference.credential`, replacing the placeholders with your IDs:

```json
{
  "inference": {
    "credential": {
      "tenantId": "<string>",
      "clientId": "<string>"
    }
  }
}
```